**Questions to settle before adopting self-hosted Claude Managed Agents**

Self-hosted Claude Managed Agents puts the Managed Agents service and its sandboxes on your infrastructure, in a cloud account or an on-premise data center. It fits when you must store agents, sessions, and session history yourself, or when model calls must go to a provider you pick. The answers below help with the decision.

**Will conversations stay inside my network?**
No. Each model call delivers the conversation so far to the inference provider, with tool inputs and tool results included. The default provider is the Claude API.

**Does the Claude API see anything beyond the conversation?**
Yes. When your server calls the Claude API, the request also identifies the session, the agent of that session, and its environment by their IDs.

**How do I obtain the software?**
Your Anthropic account team handles requests for access to the download, so begin by contacting them.

**Which terms govern the server?**
The Software License Agreement: Claude Managed Agents Server applies to the server software. Its text is published at https://www.anthropic.com/legal/self-hosted-managed-agents-license.

**What help is there for operating it?**
You run and secure the server, its database, and your sandboxes. Each release archive ships with an operator guide for its version, named `operator-guide.md`. After Claude has read that file, it can assist with configuring and running the server and with writing client code for it.

**What if I only need tools to execute on my machines?**
Choose self-hosted sandboxes, where Anthropic continues to run the service.